Leaving the effort parameter unset on the Claude API yields the model's own default, and that default varies across Claude models. One model that defaults to `high` also shares a single month, January 2026, for both its training data cutoff and its reliable knowledge cutoff. It uses adaptive thinking, in which effort steers how much the model chooses to think. That model is Claude Opus 4.8.